**Q: We have several kinds of traffic on the Claude API, and difficulty also varies inside a single chat. At what level should we pick the model?**

Pick it per conversation. Different kinds of traffic can run on different Claude models, so routing each new conversation to a suitable model is fine. Once a conversation has started, keep it on that model: switching midway starts the prompt cache over and, for many pairs of models, drops the earlier model's thinking.

For variation inside a conversation, change effort, the setting for how many tokens the model spends on thinking, text and tool calls. Its per-message form adjusts the level between user turns and keeps the cached prefix.